An accounts team extracts fields from supplier invoices and loads them into a ledger. Oleksandr, who wrote the pipeline, relies on the model's structured outputs capability and wants to confirm that a candidate model has it before he changes any configuration.

The Anthropic Terraform provider, currently in public beta, exposes this in the `anthropic_models` data source. Every model in `items` has a `capabilities` object, which maps capability names to their support details. Within it, `items.capabilities.structured_outputs` has a read-only Boolean attribute, `supported`, that indicates whether the model supports structured outputs.

```hcl
data "anthropic_models" "current" {
  model_lifecycle = ["active"]
}

output "structured_output_models" {
  value = [
    for m in data.anthropic_models.current.items : m.id
    if m.capabilities.structured_outputs.supported
  ]
}
```

If the candidate's `id` appears in this output, it is an `active` model whose `structured_outputs.supported` value is true.